Did you write your own Compose files, or mount files of your own, for a Docker Compose deployment of self-hosted Claude Managed Agents? If so, and if the release that you're leaving is 0.15.0 or earlier, the upgraded stack won't locate those files without a change from you. What needs updating is the set of earlier Compose paths.